"Who is the oldest employee?" is answered by `SELECT name, age FROM employees ORDER BY age DESC LIMIT 1;`. The average salary in Engineering comes from `AVG(e.salary)` computed over a `JOIN` of `employees` and `departments`. A list of HR staff comes from the same `JOIN` filtered with `WHERE d.name = 'HR'`. A sort with a limit, an aggregate and a filtered join make up the three few-shot examples, or sample input-output pairs, that the Claude Cookbook's Text to SQL guide of September 23, 2024 includes in its prompt to Claude.